**Q: I'm new to this plugin. Where do the company details come from when I enrich a lead with the Apollo skill?**

They come from a separate call in the third step. After enriching the person, the enrich-lead skill in the partner-built Apollo plugin has Claude call `mcp__claude_ai_Apollo_MCP__apollo_organizations_enrich` with the person's company domain. The goal is to pull firmographic context, which means descriptive facts about the company and not the individual. The contact card that the skill presents next has room for this kind of information, including industry, employee count, revenue range, total funding raised and headquarters location.